**`NO_PROXY` and `CLAUDE_BASH_NO_LOGIN` in Claude Code**

`NO_PROXY` is an environment variable that Claude Code has supported since version 1.0.93; it bypasses the proxy for the hostnames and IPs it specifies. That release also gave Windows users an alt + v shortcut for pasting images from the clipboard. `CLAUDE_BASH_NO_LOGIN`, added in version 1.0.124, skips the login shell for BashTool when set to 1 or true.

```bash
CLAUDE_BASH_NO_LOGIN=1
```